Farah tries to trim unused network access from one kind of agent, but the trimming step refuses to run for that profile, although nobody restarted anything. In the openshell-policy reference of `anthropics/claude-quickstarts`, the agent itself can cause this.

The step is shrink, which turns what Claude Managed Agents sessions stopped using into a diff of `policy.yaml`. An agent can kill its NVIDIA OpenShell sandbox's main process. The sandbox is then replaced under the same name, the audit collector cannot resume the old stream, and that is recorded as a gap. Shrink refuses the profile for a window because it fails toward keeping access when evidence is missing.

Farah can override the refusal with `--allow-missing-evidence`, once she has read the `audit_gap` entries in the ledger.